`served_version_id` offers a fallback after you stop retrying `registration_pending`, the Claude Plugins API error for an upload whose files were stored but whose skills were not fully registered with claude.ai. If an earlier version of the plugin worked, set `served_version_id` to that version, and the server registers its skills again. The change pins the plugin, which means later versions are served only when someone chooses them. Pinning cannot be undone.